Claude Tag can already read the channels it is in. As a result, when a person hands it a job in one of those channels, it begins from the team's context. Claude Tag is used in a team's channels and threads, and it has to be installed in the team's workspace before it can join channels there.